In a PHP wedding-planning chat, preview text is arriving, but the developer cannot tell when to open a new bubble or where each fragment belongs.

Claude Managed Agents (beta, header `managed-agents-2026-04-01`) answers both questions with its two preview events, sent on stream connections that opt in with `eventDeltas` (the PHP name of `event_deltas`). `event_start` says that a previewed event has begun generating and carries that upcoming event's `type` and `id` (`Type` and `ID` in C# and Go). The app opens a bubble keyed by that `id`. Each `event_delta` brings incremental content and identifies its event in `event_id`, which is `eventID` in PHP, `eventId` in Java, and `EventID` in C# and Go.

Both events are stream-only and never persisted. They are also the exception to the `{domain}.{action}` naming that persisted event types follow, so the handler matches them by their literal names.